After a board meeting, a nonprofit's IT volunteer, Sam, has a silent picture file and a separate sound file from a Zoom bot. Members want a single video they can watch.

The files are raw YUV video and raw PCM audio from the Zoom Meeting SDK for Linux. Neither has a header, so each input needs its own format flags. The Zoom plugin's Linux guide passes both to ffmpeg in one command:

```bash
ffmpeg -video_size 640x360 -pixel_format yuv420p -f rawvideo -i video.yuv \
       -f s16le -ar 32000 -ac 1 -i audio.pcm \
       -c:v libx264 -c:a aac -shortest output.mp4
```

The first line describes the video: frame dimensions, I420 planar format and raw input with no container. The second describes the audio: signed 16-bit little-endian PCM, 32kHz, mono. The last line adds `-c:v libx264 -c:a aac -shortest` and names `output.mp4`.